**Q: Where do network settings show up in a Claude API environment response? Allowed hosts, MCP servers, that kind of thing.**

They are under `config.networking`. The example response of the Claude API's beta Get Environment endpoint (`GET /v1/environments/{environment_id}`) shows this object for a cloud environment:

```json
"networking": {
  "allow_mcp_servers": false,
  "allow_package_managers": true,
  "allowed_hosts": [
    "api.example.com"
  ],
  "type": "limited"
}
```

Four fields appear. `type` is `"limited"`. Two are booleans: `allow_mcp_servers`, false here, and `allow_package_managers`, true here. `allowed_hosts` is an array, which in this case holds the single host `"api.example.com"`. These are the values of one example environment named `python-data-analysis`, so read the fields from your own response to see what yours has.